Editing the contents of a Claude Tag Bundle, the object that grants Claude access to resources like repositories, remains possible for people even when most hand edits in Slack and claude.ai are being refused. This is one of the exceptions to Claude Tag read-only mode. Claude Enterprise organizations using the beta Claude Tag API should expect the mode to block most manual changes rather than all of them.